To use the Migration to AWS plugin from the Claude plugin marketplace, the user points it at a project containing Terraform files (`.tf`) and gives it a prompt. Its listing on claude.com suggests these examples:

- "Migrate my GCP infrastructure to AWS"
- "Move off Google Cloud"
- "Migrate Cloud SQL to RDS"
- "Migrate GKE to EKS"
- "Estimate the cost of moving our Google Cloud setup to AWS"

GCP stands for Google Cloud Platform and AWS for Amazon Web Services.